An email to sales@anthropic.com, or a request to sales sent from the Claude Console, is how an organization asks Anthropic for more than the standard Claude API arrangement. It might want dedicated support, terms written for its situation, custom rate limits, or a discount tied to volume. All four fall under enterprise pricing.